Usage statistics and similar productivity data from Claude Code may be retained whenever metrics logging is turned on, even for an organization that has a zero data retention agreement. That is a stated exemption in legacy zero data retention (Legacy ZDR). Apart from it, the arrangement does cover Claude Code, provided the API keys belong to an organization governed by Anthropic's Commercial Terms of Service, called a Commercial organization, and not to a consumer Claude account.